A school-district software supplier ships a lesson planner in two editions, one on Microsoft Foundry and one on Google Cloud. The test lead is deciding what to exercise in each edition for the case where a streamed lesson plan gets halted as a possible policy violation.

That case is a streaming refusal, and the answer is the same for both editions. On Microsoft Foundry, Claude Models on Google Cloud (Anthropic managed) and Claude Models on Google Cloud (Google managed), streaming refusals have status Available in the Messages API for all models. The Messages API is the only API listed there, and Managed Agents isn't.

The test plan can focus on one path. The stream closes with no error event, `stop_reason` is `"refusal"`, and `stop_details` comes on `message_delta`. Tests should confirm that partial text is replaced, including when `category` and `explanation` are `null`.